`browser_toolset_20260801` is a toolset in the Anthropic TypeScript SDK, used with the beta Messages methods under `client.beta.messages`. A toolset is one entry in the request's `tools[]` array that declares a whole family of member tools, among them `navigate`, `screenshot` and `left_click`. When the model uses one of these members, the call comes back as a `tool_use` block. The block's `name` field holds the member, for example `'navigate'`, and its `toolset_name` field holds `'browser'`.